When an event handler fails in the sample shop service from Anthropic's claude-cookbooks repository, the remaining handlers must still run. Delivery is exactly once for each handler subscribed at the moment the event is published. On the email side, opting out stops every kind of email to that customer, and a digest goes out only if something is pending. The tinyshop sample sets these requirements in the messaging rules of its `RULES.md`.